**Self-check: true or false about `ant` CLI credentials**

Each statement concerns `ant`, the command-line tool for Claude Platform. Decide on an answer before reading the explanation.

**1. "Interactive sign-in is the only way to authenticate the CLI."**
False. The CLI accepts several credential sources: interactive sign-in, API keys, named profiles and Workload Identity Federation.

**2. "A container that calls the Claude API should run `ant auth login`."**
False. That command is intended for local development and scripting on your own machine. Containers, servers and CI are non-interactive, and Workload Identity Federation is the option for them.

**3. "`ant auth login` authenticates against the Claude Console."**
True. It opens a browser-based OAuth flow against the Console.

**4. "The credentials end up at the same default path on every operating system."**
False. They are stored under `$ANTHROPIC_CONFIG_DIR`, whose default is specific to the operating system.

**5. "Every sign-in creates `configs/<profile>.json`."**
False. A profile is the name under which the CLI stores a sign-in. Signing in writes `credentials/<profile>.json`, while `configs/<profile>.json` is created by the first sign-in for that profile.

**6. "After `ant auth logout`, the profile has forgotten its workspace."**
False. The command removes the stored credentials of the active profile, the one used when no profile is named. Its organization and workspace are kept.

**7. "One command wipes every profile, settings included."**
True:

```bash
ant auth logout --all
```

It revokes the tokens on the server and removes all profiles and credentials, along with their organization and workspace settings.